# Self-test: four calls to make about a Claude Enterprise MCP tunnel

Each scenario assumes an MCP tunnel in Claude Enterprise that runs on Docker Compose. To test it, a member asks Claude to use a tool from the tunnel's custom connector, and an engineer reads the `request completed` lines in the log of `mcp-proxy`, the stack's proxy. Each line's `status` is the MCP server's response.

**1. The log has a `401` from a moment before the member clicked Connect. Should the engineer investigate it?**

No. A `401` before sign-in is normal, so the engineer moves on to the line for the tool call itself.

**2. The member made the tool call, the engineer checked the log within 2 minutes, and no line matches the call. Can the test be marked as passed?**

No. Without a line for the call, the tunnel isn't verified. The same holds when a line exists for the call but its status is neither `200` nor `202`. In both cases, the engineer finds where the request failed.

**3. The tunnel runs on three hosts, and only two show a new line. The procedure in use doesn't name an install to test. Is the work finished?**

Not yet. With several clusters or hosts, the engineer reads the log on each one, and the member repeats the call until all three show a new `request completed` line. Only a procedure that names the install to test changes that requirement.

**4. The test passed, and a colleague wants to run the cleanup step that removes the tunnel. Members plan to use the connectors tomorrow. Should the colleague go ahead?**

No. Removal is for a tunnel that isn't needed anymore, and this one is still needed.